To revisit the page of sessions just before the current one in Claude Managed Agents (beta), your own code has to make the request. Read the `prev_page` cursor out of the response, then pass it as `page`; here, in Python, the variable holds that cursor:

```python
earlier = client.beta.sessions.list(page=prev_page_cursor)
```

`GET /v1/sessions` is currently the sole endpoint that supplies `prev_page`. The SDK won't take this step for you, because auto-pagination in every Anthropic SDK is forward-only.